**`getUserContext` and `user.status`**

`zoomSdk.getUserContext()` is the Zoom Apps SDK call that a Zoom App uses to detect a participant's authorization state, which appears in the `status` field of the result. The Zoom plugin's guest mode example in Anthropic's `knowledge-work-plugins` repository branches on it: `'authorized'` gets the full app, `'authenticated'` gets a limited app with an authorize button, and any other value gets a guest view with an authorize button.

```javascript
const user = await zoomSdk.getUserContext();

if (user.status === 'authorized') {
  showFullApp();
} else if (user.status === 'authenticated') {
  showLimitedApp();
  showAuthorizeButton();
} else {
  showGuestView();
  showAuthorizeButton();
}
```